The column headers `Source | [Base Year] Size | CAGR | [Target Year] Projection` are an example layout for a breakdown table comparing market estimates source by source. Such a table typically shares its slide with the current market size and its year, the compound annual growth rate (CAGR) and its period, a projection and its target year, consensus or summary figures, and key takeaways, with a citation for every data point. That describes the market sizing/TAM (total addressable market) slide in the Content Mapping Reference of the pitch-deck skill, in Anthropic's anthropics/financial-services repository (Pitch Agent plugin).